**Hide session rail, Show session rail, and Activity panel**

**Hide session rail** and **Show session rail** toggle the session details panel, the cards beside the chat in Claude Desktop's Code tab. They are in the session's title bar, or under **View options** in that bar's **⋯** menu. Some title bars show an **Activity panel** button instead, and clicking it does the job there. If the panel disappears when a mod's backdrop shows, click **Show session rail** or **Activity panel** to bring it back.